**Q: I'm putting a rough budget together. A colleague remembered that about a hundred ten-minute Zoom co-browse sessions a day comes to somewhere between $30 and $50 daily. Does that match anything written down?**

It matches the estimate in the co-browsing guide of the partner-built Zoom plugin, found in the anthropics/knowledge-work-plugins repository on GitHub. The guide's arithmetic is 100 sessions per day at an average of 10 minutes each, which makes 1,000 minutes per day. It puts the cost of that volume at roughly $30-50 per day, depending on the plan.

The figure is the guide's approximation for Zoom Cobrowse SDK usage, which it says is paid per cobrowse minute and requires SDK Universal Credits. It refers readers to zoom.us/pricing/sdk for Zoom's pricing.